An accountant named Grace receives a client's quarterly estimate prepared with Claude. She wants to check where the bracket and self-employment figures came from, and why the document is laid out the way it is.

The tax-season-organizer skill in Anthropic's small-business plugin splits those two concerns across two reference files. The numbers come from `reference/calculation-assumptions.md`, which holds the full tax math, the 2025 bracket table, the self-employment (SE) tax walkthrough, YTD-vs-annualized treatment and missed quarters. Its brackets, wage base and due dates are 2025 figures, so for another tax year the skill tells Claude to say so before showing any number and then cite IRS.gov or ask the owner.

Layout comes from `reference/output-formats.md`, which holds the document structure for both the quarterly summary and the 1099 package. Grace would open the first file for the math and the second for the structure.